**Q: Claude skipped my pull request, saying there's "no extra usage available to pay for this review". What is extra usage here, and who can sort it out?**

An Owner of your organization can. When the "⚠️ Code review skipped" comment says "has no extra usage available to pay for this review", one of two things has happened: your organization's usage credits balance is empty, or the organization's overall monthly spend limit was reached. In either case Code Review couldn't pay for the review and skipped it.

Ask an Owner to add usage credits or raise that overall limit. After that is done, post `@claude review` on the pull request, which requires write access, to get the review.